**Decision guide: Enterprise Data Controls or Enterprise Frontier Safeguards?**

Anthropic Human Review is the process in which a small team of approved reviewers at Anthropic examines findings from automated safety monitoring. An organization that wants it off has up to two routes, depending on the platform that it uses.

**Start with the platform.** On Claude Models on Google Cloud (Anthropic managed) and on Claude Platform on AWS, there is a single route: Enterprise Frontier Safeguards (EFS). Nothing else turns Anthropic Human Review off there.

**On Claude Platform, choose by storage and reviewer.**

- Pick Enterprise Data Controls, which is in beta on Claude Platform, to keep Anthropic-managed storage and switch Anthropic Human Review off.
- Pick EFS to bring your own storage and run the review yourself. An EFS workspace always has Anthropic Human Review off, and your own team receives a Safety Case to review in place of Anthropic's team.

Eligible enterprise organizations on Claude Platform can get both options by accepting the terms from the Programs page in the Claude Console.

**Know what customer-owned storage involves.** Anthropic's systems put your Sealed Safety Data in your bucket and read it back from there to run automated safety monitoring.

**Check Claude Managed Agents before deciding.** With Anthropic Human Review off, the service runs sessions only when three things are all true: you reach Claude Platform directly and not through a cloud provider, the workspace uses EFS for your own organization and not to offer it to your customers, and no user profile is attached to the workspace. A workspace that turns review off without EFS therefore fails the second condition and can't run sessions.